Long-lived sandboxes are the ones exposed to a token-expiry failure that the openshell-policy project in Anthropic's claude-quickstarts repository observed on NVIDIA OpenShell 0.0.116 and had not yet re-checked on 0.1.2. Once a sandbox outlived its JWT's time to live, the token was never renewed, and the channel between supervisor and gateway broke with `ExpiredSignature`. The sandbox then flushed no logs or denials, received no policy refresh, and failed on `sandbox exec`. The failure occurred with one setting in place, which the project does not set: `gateway_jwt.ttl_secs`.